**How to gather published protocols with the clinical-trial-protocol skill**

These are the instructions that Anthropic's clinical-trial-protocol skill, found in the healthcare plugin of the anthropics/healthcare repository, gives Claude for studying existing trial protocols during its research step.

**Stay within one data source.** The constraint reads: "Use ONLY ClinicalTrials.gov MCP Server". Generic web searches are not to be performed for published protocols.

**Retrieve the documents.** For each relevant trial, call `get_trial_details` with its `nct_id`, the ClinicalTrials.gov identifier. Where a protocol PDF is available through the MCP interface, extract it.

**Pull out six elements.** From each protocol, take:

- the protocol structure
- endpoint definitions
- the inclusion/exclusion structure
- statistical analysis plans
- visit schedules
- safety monitoring

**Keep the user informed.** The skill says always to report status, so that database queries and document reviews are visible to the user in real time. It supplies fixed formats for these messages, including:

```
🔍 Searching [DATABASE] for [terms]...
📄 Reviewing [TYPE]: [name/number]...
✓ Found [N] results: [summary]
```

**Read thoroughly.** The skill asks Claude to be thorough and gives the reason: "protocol quality depends on good research".

**Save selectively.** Not everything retrieved is stored. The research summary waypoint, the file that records this step's findings, holds structured summaries of the top 5-10 similar trials, the key FDA regulatory pathway information, and the design and endpoint recommendations. Full trial details beyond the summary are discarded.